Whether an admin can clear a linking problem alone, while preparing an AWS account for zero data retention (ZDR) on Amazon Bedrock, depends on the case. Two situations go to the Anthropic account team: the Verification Portal not displaying the terms, and the account being linked to an organization that doesn't contain your user profiles. A third you can solve yourself by making a new access request in AWS and signing in to the other organization. That applies when the account is linked to a different organization that does hold the profiles.